**Entity resolution in a Claude-built knowledge graph**

Entity resolution is the stage that collapses different surface forms of one real-world entity into a single canonical node. In the Claude Cookbook knowledge graph guide, published March 23, 2026, it follows extraction, where `claude-haiku-5-5` pulls entities and relations out of each document through the Anthropic Python SDK. That raw output contains overlapping mentions: "NASA" alongside "National Aeronautics and Space Administration", or "Neil Armstrong" alongside "Armstrong". Without resolution, a graph built from those names splits one concept across disconnected nodes.